**Claude in healthcare: Anthropic's four highlighted use cases**

Anthropic's healthcare solutions page (claude.com/solutions/healthcare) addresses organizations of every size, "From health startups to enterprise organizations." Its central claim is that Claude helps these organizations move faster without sacrificing accuracy, safety, or compliance. The intended result is summarized in one line: "Less administrative work, more time with the people you serve." The page speaks of Claude in general and ties none of its use cases to a particular model version.

Four use cases illustrate the claim:

1. Prior authorization
2. Insurance claims appeals processing
3. Care coordination and patient messaging triage
4. Ambient scribing for clinical documentation

Two of these show how Anthropic frames the administrative problem. Prior authorization is the process of obtaining a payer's approval for a procedure before it takes place. According to Anthropic, these reviews take hours of cross-referencing, and patients wait in the meantime. The company describes three contributions from Claude: it flags gaps in documentation, it catches who has been overlooked, and it drafts requests that are ready for review.

Patient messaging triage means sorting incoming messages by what each one needs. Anthropic says Claude can sort hundreds of patient messages a day in seconds. In the company's description, Claude identifies the urgent issues, drafts responses to routine questions, and routes everything else to the experts.

In both cases Anthropic describes output that goes on to a person. Prior authorization requests are drafted for review, and messages that are neither urgent nor routine are passed to experts.